Fallback after a Claude streaming refusal, which is a stream stopped by a safety classifier, reuses the stream that the app already has open. The second model's events are added to it. This holds for server-side fallback, where the Claude API does the retry, and for client-side fallback, where the SDK does it. One exception applies to Claude Haiku 5.5: it has no server-side fallback, and client-side fallback on that model retries only some refusals in a stream.